`role_ids` is a field of the RBAC Group shown in the example response of List RBAC Groups (`GET /v1/organizations/rbac_groups`), a beta organization endpoint of the Claude API restricted to Claude Enterprise organizations. It holds an array of RBAC (role-based access control) role IDs. For the sample group named `"Engineering"`, the array has a single entry:

```json
"role_ids": [
  "rbac_role_016J8xVtKpDq3Wy9ZmN2hR4s"
]
```